Archiving a workspace doesn't prevent it from being taken off a telemetry destination's workspace list in the Claude API. Someone tidying a destination's list who finds an archived workspace on it can drop that entry with the ordinary removal request. That request is the Remove a Telemetry Destination Workspace endpoint, sent as `DELETE /v1/organizations/telemetry_destinations/{destination_id}/workspaces/{workspace_id}` with the archived workspace's `wrkspc_...` ID in the final path segment.